Tool discovery is the step that precedes the Claude request in an application using the Model Context Protocol (MCP) with Claude. Once a user submits a query, the application's server asks its MCP client for the available tools. The client sends a ListToolsRequest to the MCP server and receives a ListToolsResult. Only then does the application's server send Claude the user's query together with those tools.